Listing user profiles through a Google Cloud project means authenticating with an access token printed by `gcloud` and placing the project in the URL path. With `ANTHROPIC_GOOGLE_CLOUD_PROJECT` set, this curl command fetches the first page:

```bash
curl https://claude.googleapis.com/v1/projects/$ANTHROPIC_GOOGLE_CLOUD_PROJECT/locations/global/claudeOrganization/invoke/v1/user_profiles \
    -H 'anthropic-version: 2026-10-21' \
    -H "Authorization: Bearer $(gcloud auth application-default print-access-token)"
```

The request is the Google Cloud (Anthropic managed) version of List User Profiles, the beta Claude API endpoint otherwise written `GET /v1/user_profiles`.